Per-role model access and effort caps let a Claude Enterprise organization treat roles differently. Besides the organization-wide default model, a custom role can have its own default model and its own effort cap, which is the ceiling on the effort level that role can use. This matters for spend because most members never touch the model picker, so most usage runs on the default.